A site that sends `X-Frame-Options` with `DENY` or `SAMEORIGIN` can still be embedded in an MCP App view in Claude. Browsers give priority to a second header when both arrive, so adding that header resolves the console error that names `X-Frame-Options`. It has to list `https://claude.ai` along with the sandbox host, which is the connector's own host under `claudemcpcontent.com`. The directive that the site adds, and that the browser obeys, is `frame-ancestors`.